`limit=20` in the Python SDK call below fixes how many Claude Enterprise members arrive per page. It does not cap how many the loop prints, since iterating makes the SDK request further pages by itself. The call lists members through the Admin API, newest first, and every member record has `id`, `email`, `name`, `role` and `added_at`.

```python
client = anthropic.Anthropic()

users = client.organization.users.list(limit=20)

for user in users:
    print(f"{user.id}: {user.email} ({user.role})")
```